**No schema and no name to write for Java tools**

Renaming a Java input class from `GetWeather` to `GetForecast` renames the tool Claude sees from `get_weather` to `get_forecast`, because the Claude Java SDK snake-cases the class name. The JSON schema and the parsing of Claude's input come from that same class, so the developer writes neither by hand. Strict tool use is switched on as well, since the SDK sets `strict: true` on the tool. This is how `BetaRunnableTool` behaves in the tool runner, a beta helper that runs tools automatically.